A developer comparing workflows with agents for a Claude project can turn to the lesson "Workflows vs agents" in Claude Academy. It follows lessons on parallelization workflows, chaining workflows, routing workflows, agents and tools, and environment inspection. Together they belong to the eighth module of the course "Claude on Google Cloud", titled "Agents and workflows".